# How to Combine Command and Prompt Hooks for Bash Validation

The file `plugins/plugin-dev/skills/hook-development/references/migration.md`, part of the plugin-dev toolkit's hook-development skill in anthropics/claude-plugins-official, covers migrating Claude Code plugin hooks from basic command hooks (which run shell commands) to advanced prompt-based hooks (which pass criteria to an LLM). It also shows a hybrid that uses both for multi-stage validation.

1. Create a `PreToolUse` entry with the matcher `"Bash"`.
2. Add a command hook to its `"hooks"` array for fast deterministic checks. The guide's example calls `quick-check.sh` with a timeout of 5.
3. Add a prompt hook to the same array for complex reasoning, with a timeout of 15.

```json
{
  "PreToolUse": [
    {
      "matcher": "Bash",
      "hooks": [
        {
          "type": "command",
          "command": "bash ${CLAUDE_PLUGIN_ROOT}/scripts/quick-check.sh",
          "timeout": 5
        },
        {
          "type": "prompt",
          "prompt": "Deep analysis of bash command: $TOOL_INPUT",
          "timeout": 15
        }
      ]
    }
  ]
}
```

The hybrid's prompt is brief. For a model of more detailed criteria, the same guide has a standalone Bash validation prompt, also under matcher `"Bash"` with timeout 15. That prompt inserts `$TOOL_INPUT.command` and asks the LLM to look for destructive operations (rm -rf, dd, mkfs, etc.), privilege escalation (sudo) and network operations without user consent, then return 'approve' or 'deny' with an explanation.

The reasons for including a prompt hook are the four advantages that the guide lists: the LLM reasons in natural language about context and intent, the hook adapts better to unexpected edge cases, no bash scripting is needed so it is simpler to write and maintain, and complex validation logic can be expressed without coding.